**Exact wording, please: a prompt line that makes a Claude ticket classifier disregard how upset the customer is.**

Here is a sample instruction, shown inside a Python prompt string for a Claude API classifier running `claude-haiku-5-5`:

```python
classification_prompt = f"""You will be acting as a customer support ticket classification system.
Ignore all customer emotions. Focus only on analyzing the intent of the customer's request and what information the customer might be asking for.

{ticket_contents}
"""
```

It targets a known edge case in which a dissatisfied customer's tone might lead the model to address the emotion over the underlying problem. This wording suits routing where intent alone should decide the category. If you want sentiment to take priority in some cases, write directions that say when. The snippet omits your intent list and output format.